To get a Claude Managed Agent's reply into a Slack thread, a bridge has to learn two things: that someone mentioned the bot, and that the agent's session has gone idle. The first signal comes from Slack, with `channel`, `ts`, `thread_ts`, `user` and `text`. The second comes from Anthropic and holds nothing but a session ID. What the agent wrote travels in neither message. In Anthropic's claude-quickstarts repository, the `managed-agents/slack` bridge receives these signals at `/slack/events` and `/managed-agents/webhook` respectively.